**Q: What do I need to install and import before generating charts with the initiating-coverage skill?**

Step 1 of Task 4 (Chart Generation) in the initiating-coverage skill, from the equity-research plugin in anthropics/financial-services, sets up a Python environment. It begins by installing five libraries:

```bash
pip install matplotlib seaborn pandas numpy plotly
```

The script header then imports matplotlib.pyplot, seaborn, pandas, numpy and the `Rectangle` class from `matplotlib.patches`, and turns off warning messages:

```python
import matplotlib.pyplot as plt
import seaborn as sns
import pandas as pd
import numpy as np
from matplotlib.patches import Rectangle
import warnings
warnings.filterwarnings('ignore')
```

Although plotly appears in the install command, the header itself does not import it.